A procurement analyst at a logistics firm was asked a simple question by her director: whose AI is actually behind the smart features in the chat tool the company uses every day? She found the answer in Anthropic's customer case study on Slack. It describes Slack, a Salesforce company, as a large software company located in North America and calls it "the agentic work operating system." According to the case study, Slack teamed up with Anthropic as a key AI collaborator to change how teams communicate and access knowledge. Slack builds its AI features on Claude models, and the Anthropic product listed for Slack is the Claude Platform. Her note to the director read: Slack's AI features run on Claude models, through the Claude Platform, with Anthropic named as a key AI collaborator.